Marcus likes to begin a Claude Code session with normal permission prompts, but later in a long refactor he sometimes wants to stop being asked, without quitting and relaunching.

The `--allow-dangerously-skip-permissions` flag gives him that option. It adds `bypassPermissions`, the mode that skips permission prompts, to the set of modes he cycles through with `Shift+Tab`, but it doesn't start the session in that mode:

```bash
claude --permission-mode default --allow-dangerously-skip-permissions
```

There is a side effect he needs to know about. While `bypassPermissions` is in the cycle of an interactive terminal session, most edits and commands that Claude attempts in plan mode can run with no prompt, before Marcus approves a plan. With this flag set, he can't rely on plan mode to hold changes back until he signs off.